**Q: Self-hosted runner for Claude Code: any way to get advance notice of secret expiry, and to measure queue time?**

Claude Code 2.1.346 (December 11, 2026) added both to the self-hosted runner. For the environment secret, the runner gained a daily log warning that starts 30 days before the secret expires, plus a metric that holds the expiry time. For queueing, each runner's `/metrics` gained this metric:

```
claude_code_self_hosted_runner_session_queue_wait_seconds
```

It reports how long sessions waited for a runner. Watch the logs or the expiry metric to learn when the secret runs out, and read the queue wait metric to see whether sessions are waiting long before a runner takes them.